**Revoking our key makes every bit of searchable content unreadable, right? Claude Enterprise, CMEK added after we'd been using the product for a while.**

No, there is an exception. Content that was indexed for search before your customer-managed encryption key (CMEK) took effect is held under Anthropic's key, and revoking your key doesn't lock it. That older index content stays under Anthropic's key until one of two things happens: it gets updated or it gets deleted. On Claude Enterprise, chats and project files added or updated after the key takes effect, which is up to a day after you add it, are indexed under your key instead.